**The second model seems to start from scratch**

A genealogy research tool lets users change Claude models partway through a session. One user spent an hour untangling two ancestors who shared a name, changed models, and reported that the assistant no longer seemed to build on its earlier deductions. The developer confirmed that the full history was sent intact.

Sending everything doesn't guarantee that the reasoning survives. Claude's earlier reasoning travels in thinking blocks, and the Claude API drops any block that the model handling the request can't read. Some model switches keep the reasoning and others don't, so the tool shouldn't promise continuity across every pair in its model menu.

The code itself needs no filter. It should keep sending the blocks unchanged, and dropped blocks aren't billed. Before offering a particular switch, the developer should check Anthropic's "Switch models and back" guidance, which says which switches keep the reasoning.